A new contributor reading older Model Context Protocol (MCP) discussions sees extensions described only as "experimental" or "official". She cannot find where Beta fits and wonders whether she missed something.

Those discussions may reflect SEP-2133, which defined just two kinds of MCP extension and had no notion of maturity. An experimental extension lived in an `experimental-ext-` repository and came with no stability promise. An official extension lived in an `ext-` repository and had graduated through an Extensions Track SEP.

SEP-3392, created on 2026-09-25, updated that lifecycle. It introduced Experimental, Beta and Stable stages, along with promotion to the core specification. To learn how mature an extension in an `ext-<area>` repository is, she should check whether its specification sits in `specification/experimental/`, `specification/beta/` or `specification/stable/`.